**Onboarding note: taking over our eval hill-climb**

Welcome to the project. We tune our Claude-powered app with the `/claude-api hillclimb` loop: change something, rerun the fixed eval, record the round in its own `vN/` directory. Most rounds run headless, so there is no chat history to catch up on.

Start with `narrative.md`. The status table at the top has one row per round and is on disk even for headless runs. If you have the full report viewer, its NARRATIVE panel renders the same file. Either route shows you the state of play in one screen, and a resumed session relies on it the same way. That holds only while the file is kept current.

Please don't add notes to the bottom of that file. After each scored round it is overwritten wholesale. A model reads all the `vN/change.md` rationales and all the `vN/summary.json` results, then writes one short paragraph that names the winning variant and explains the win in terms of the harness changes so far. It is a snapshot, not a log.

You will probably write some held-out cases of your own. Being privately authored gives them no exemption: if you report a number from them, the cases and their raw results must land in the recorded `vN/` layout. A run log alone is never enough.

Some of our rounds execute in remote sessions, which are ephemeral. For those, and for any CI runner, copy each round's `vN/` to storage that survives the session or machine.